**Limits and rejection conditions compared: `anthropic_beta_deployment`**

The Anthropic Terraform provider's deployment resource creates agent sessions from a fixed configuration. Its collection arguments differ in purpose and in how many entries they allow.

| Argument | Required | Purpose | Limit |
|---|---|---|---|
| `initial_events` | Yes | Events sent to each session immediately after creation | 1 to 50 |
| `resources` | No | Repositories, files and similar items mounted into each session's container | 500 |
| `vault_ids` | No | Vaults of stored credentials available to the agent in sessions | 50 |
| `metadata` | No | Arbitrary key-value pairs | 16 pairs; keys up to 64 characters, values up to 512 |

The configuration of the container that receives those mounts comes from the environment identified by the required `environment_id`. An optional `description` string records what the deployment does.

Two other optional arguments are constrained by what the API accepts.

The first is `budget`, the spend ceiling copied onto each session. It can be set only when the deployment agent's model has a public list price, and the request is rejected otherwise. For a multiagent roster the check recurs: every fire that copies the cap re-validates the roster in full and fails closed the same way.

The second is `betas`, which adds values to the `anthropic-beta` header beyond the provider's own `betas` and the always-sent `managed-agents-2026-04-01`. Modifying only that list is an in-place update. If the API stops accepting a listed value, the remedy is to correct the list and then run `terraform apply -refresh=false`.